**Q: I've been assuming Claude Fable 5 gives smarter output than Claude Sonnet in Claude Code because it's bigger. Is that a fair assumption?**

It is, according to Lydia Hallie's article "Choosing a Claude model and effort level in Claude Code," published July 7, 2026. The article raises the expectation that larger models like Claude Fable 5 provide smarter output than Claude Sonnet and calls that assumption accurate. Its stated basis is that Anthropic's largest models are more capable according to industry-standard benchmarks. The same article still recommends smaller models for more routine tasks and larger models for more complex or ambiguous ones.